**Update Agent on Google Cloud (Anthropic managed): complete call**

Update Agent modifies an existing Managed Agents agent (beta). Its Google Cloud (Anthropic managed) form puts the project and workspace in the URL and authenticates with a `gcloud` access token:

```bash
curl https://claude.googleapis.com/v1/projects/$ANTHROPIC_GOOGLE_CLOUD_PROJECT/locations/global/workspaces/$ANTHROPIC_GOOGLE_CLOUD_WORKSPACE_ID/invoke/v1/agents/$AGENT_ID \
    -H 'Content-Type: application/json' \
    -H 'anthropic-version: 2026-10-21' \
    -H 'anthropic-beta: managed-agents-2026-04-01' \
    -H "Authorization: Bearer $(gcloud auth application-default print-access-token)" \
    -d '{"description": "updated", "version": 1}'
```

The update is refused unless the server's current version equals 1.